Fourteen contractors can read Secrets in the Kubernetes namespace of a robotics startup's parts-lookup service. A platform engineer there is about to load the company's main signing key into that namespace because it is the one already on hand.

That would expose the key to all fourteen. When you supply a certificate authority (CA) and its key to a Claude Enterprise MCP tunnel, the key goes into the deployment. On Kubernetes, anyone who can read the namespace's Secrets can read it. On Docker Compose, anyone who can read `data/` can.

The engineer should keep the company CA out of the deployment and create a CA for this tunnel only, in a new, empty directory. The procedure for replacing your own CA puts the key in the deployment too, so it is only for installs that supplied a CA and its key (`caSecret` on Helm, `--ca-dir` on Docker Compose).